**Telling diagnosis rows from export rows**

Diagnosed stoppages and exported stoppages share one downtime log in the `daily-production-report` skill, so each row states where it came from. An export row is marked `mes_export` or `historian_export`, while a row produced by a diagnosis is marked `breakdown_diagnosis`, written with an underscore even though the skill's name, `breakdown-diagnosis`, uses a hyphen. The field holding these values is `source_system`, defined in the claude-for-manufacturing plugin's downtime record contract, `downtime-record.md`.